Nobody on Yuki's engineering team remembers who set up one of the organization's trusted identity providers or when it last changed. She has been searching old chat threads for a clue.

The answer is on the record itself. The Claude API's beta Get Federation Issuer endpoint, `GET /v1/organizations/federation_issuers/{federation_issuer_id}`, returns a `BetaFederationIssuer` object for a registered external OIDC identity provider. It carries three pairs of timestamp and actor fields:

- `created_at` and `created_by_actor_id`
- `updated_at` and `updated_by_actor_id`
- `archived_at` and `archived_by_actor_id`

Yuki reads the first pair for the record's creation and the second for its update, with times in a form like `"2024-10-30T23:58:27.427722Z"`. The third pair covers archiving. To make the request she needs the issuer's `fdis_...` ID and an OAuth access token with the `org:admin` scope. Admin API keys are not accepted.